**Do I still pass Skills betas through `extra_headers`?**

*I've been in the habit of stuffing beta flags into `extra_headers`. Is that right for Claude Skills, and which flags do I need?*

Use the `betas` parameter of `client.beta.messages.create()` instead. That is how the Claude Cookbook Skills tutorial (October 14, 2025) enables beta features per request in the Anthropic Python SDK, and it explicitly prefers `betas` to `extra_headers`. Three values are involved, each with its own job:

- `code-execution-2025-08-25` turns on code execution.
- `files-api-2025-04-14` is required for downloading the files Claude creates.
- `skills-2025-10-02` turns on the Skills feature itself.

Passed together, the argument looks like this:

```python
betas=["code-execution-2025-08-25", "files-api-2025-04-14", "skills-2025-10-02"]
```